A youth orchestra's tour manager, Devendra, has three bookings to research. Four string players need to fly to a festival and back, a guest conductor needs a single outbound flight in a better cabin, and the festival dates might still move by a few days. He wonders whether one flight tool inside Claude can handle requests this different.

The Kiwi.com connector for Claude covers each of them. It supports one-way and round-trip searches, so both the conductor's single flight and the players' return journey fit. It accepts multiple passengers, which suits the group of four. It supports all cabin classes, so the conductor's cabin can be searched as well. Flexible dates are also supported, which helps while the festival schedule is unsettled. Devendra can add the connector from its page in the Claude marketplace with "Add to Claude."